`capabilities/content_moderation/data/ugc/policies.md` is a file in Anthropic's claude-cookbooks GitHub repository. It belongs to the content moderation recipe and holds a sample policy for user-generated content, meaning material such as comments, forum posts and product reviews. The document is written in plain English and titled "Community Content Policy — Northwind Media". Northwind Media is a sample company, and the file is example data for the recipe. It is neither a real company's policy nor a policy of Anthropic.